Two statements in a Claude marketplace listing explain how a Pine Labs merchant's account is reached and whose data is returned. The first says OAuth is the mechanism that secures access. The second says that results are limited in scope to whichever merchant account is signed in. Both describe the Pine Labs One connector for Claude.